**Choosing an example slash command to start from**

Anthropic's plugin-dev plugin, published in the anthropics/claude-plugins-official repository, includes a command-development skill with sample Claude Code slash commands. Four of them suit four different needs.

**If the question is where the repository stands,** start from `/git-status`. It takes no arguments and sets `allowed-tools: Bash(git:*)`. Inline bash calls collect the current branch (`git branch --show-current`), the status (`git status --short`), recent commits (`git log --oneline -5`) and remote status (`git fetch && git status -sb`). Claude is then told to summarize the changes, suggest next actions and raise any warnings or issues.

**If the concern is vulnerabilities,** start from `/security-review`, which sets `allowed-tools: Read, Grep` and `model: sonnet`. It directs Claude toward SQL injection, cross-site scripting (XSS), authentication or authorization problems, insecure data handling and hardcoded secrets or credentials. It also has Claude check input validation, output encoding, secure defaults, safe error messages and logs free of sensitive data. Each finding needs a file and line number, a severity (Critical/High/Medium/Low), a description and a recommended fix, with issues prioritized by severity.

**If one file's tests need running,** start from `/test-file`. It runs the tests for the file passed as `$1`, and Claude analyzes passes and failures, coverage, performance issues and flaky tests. When failures are found, Claude is to suggest fixes drawn from the error messages.

**If a file needs documentation,** start from `/document`, whose `argument-hint` is `[source-file]`. The result is Markdown project documentation with an overview, API documentation (signatures, parameters and return values with types, exceptions), usage examples, and implementation notes covering complexity, performance and known limitations.